# Questions about removing and keeping a goal in Claude Code

A goal is the completion condition set with `/goal`. Claude keeps taking turns toward it while an evaluator model checks it after each one.

**How do I cancel a goal that hasn't resolved?**
Run `/goal clear`. The reply is `Goal cleared:` plus the condition. If no goal was active, the reply is `No goal set`.

**Do other words work in place of `clear`?**
Yes. Claude Code accepts `cancel`, `none`, `reset`, `off`, and `stop` as aliases, so `/goal off` has the same effect.

**Does a goal survive `/clear`?**
No. Starting a new conversation with `/clear` removes any active goal.

**Does it survive the end of a session?**
A goal that was active when the session ended is restored when you resume with `--continue`, `--resume`, or the session picker. Its timer and turn count start over. Restoring from the `claude --resume` picker requires Claude Code v2.1.239 or later.

**The evaluator called my condition impossible. Should I clear it?**
There's nothing to clear. That verdict means the evaluator judged that the condition can never be satisfied, and Claude Code has already removed the goal and logged a failed entry with the reason in the transcript.

**A turn failed and the goal is waiting to retry or is paused. Must I set it again?**
No, it is still set. Send a message at any time and the next turn begins right away.

**Can I stop the automatic retries?**
Set `CLAUDE_CODE_GOAL_CHECKIN_MINUTES` to `0`. That value also turns off check-ins, in which Claude Code asks Claude to look at background work that has kept the goal waiting.